`vcrpy` is one of several Python libraries that intercept HTTP by patching the `httpx` module. `respx`, `pytest-httpx`, Sentry's `httpx` integration and OpenTelemetry's `HTTPXClientInstrumentor` work the same way. The `anthropic` Python SDK 1.x sends its requests through `httpx2`, the maintained fork of `httpx`, so these patches no longer touch SDK traffic. The libraries still import without error, which makes the loss easy to miss. Running the alias below before any of them, or `httpx` itself, is imported makes them see the SDK's requests again.

```python
import httpx2

httpx2.alias_httpx()
```